During a design review, a security architect named Ilse raises a question about the legal team's new agent: what happens if someone files a ticket whose text was written to mislead it?

Launch Radar, the Claude Managed Agent template in anthropics/claude-for-legal that scans Jira, Linear or Asana for launches needing legal review, treats tracker tickets as untrusted input. A product manager can put arbitrary text in a title, description or comment, and an attacker can file a ticket. The README states that the triage routes on content and does not vouch for the ticket.

The template responds with three-tier isolation. The first tier is `tracker-reader`, the only one that touches untrusted tracker content. The second is `risk-classifier` together with the orchestrator. The third is `memo-writer`, which holds the Write tool.